`resourceUri` and `visibility` are the two `_meta.ui.*` keys that Anthropic's `build-mcp-app` skill places on the tool in an MCP app (an MCP server with in-chat widgets). The first names which `ui://` resource the host renders for that tool's results. The second, written `visibility: ["app"]`, hides a widget-only helper tool from Claude's tool list. A geometry or image fetcher called via `callServerTool` is the skill's example of such a helper.

```typescript
_meta: { ui: { resourceUri: "ui://widgets/contact-picker.html" } },
```